The role whose name ends in `review` lets Anthropic write, read and list Safety Cases under `review-cases/` in an Amazon S3 bucket for Enterprise Frontier Safeguards (EFS, in beta) customer-owned storage. This IAM role also writes summaries under `review-summaries/` and Safety Notices under `review-notices/`, and it can permanently delete cases, summaries and Safety Notices. Under `review-responses/`, where your team's responses are kept, it only reads and lists. It can't write, change or delete a response.